**Scope of `user.interrupt` in Claude Managed Agents**

*"What decides how much of a multiagent session an interrupt stops?"*

The `session_thread_id` field does. In Claude Managed Agents (beta), a `user.interrupt` that carries it targets that single thread. Without it, the event interrupts every non-archived thread in the session, including the primary thread. Both forms in Python, where `thread_id` is a thread's ID:

```python
one_thread = {"type": "user.interrupt", "session_thread_id": thread_id}
all_threads = {"type": "user.interrupt"}

client.beta.sessions.events.send(session.id, events=[one_thread])
```

Use the first shape to stop one subagent, and the second to halt the whole session. When the agent has dynamic workflows turned on, separate rules govern what an interrupt does to open workflow runs and their threads, so this summary does not settle that case.